**Questions a support team asks about `access_denied` in Claude linked billing**

These answers cover linked billing in Claude Platform OAuth, a beta feature. In it, a *connection* is the record that ties a customer's Claude organization to one of the app's user profiles.

*Is the customer partly linked after the error?*
No. Linking errors from `auth.claude.com` reach the app on its redirect URI or from the code exchange, and none of them creates a connection.

*The description says the user declined. Did they?*
Not necessarily. The text `the user declined the request` accompanies a click on **Cancel**, an approval page with no organization to offer, a wrong **Who can link** setting, and a person missing from the **Test users** list of an app that isn't live. The one informative text is `the request cannot be approved for this organization`: the selected organization can't approve the app, so the person should pick another.

*Why would the approval page list no organization?*
There are four reasons. The person holds neither the Admin nor the Billing role in any Claude organization. The app is live and the person's only organization is its owner. The user profile that was sent is linked to an organization that the person can't approve for, which may produce `user_profile_already_linked` instead. Or the person's only organizations are of a kind that can't link.

*What should we tell the customer?*
The redirect carries `error=access_denied` and the app's `state` value. After the developer has ruled out the two causes in the app's own setup, say that linking didn't complete, without implying a refusal. Ask which Claude account they signed in with and what role they hold in the organization that they want to link.

*How do they retry?*
Send them to approve again with a new pushed authorization request.